Two engineers at a chess-coaching site disagree. One wants Claude to query the opening database with as little plumbing as possible. The other is adding a tool that moves pieces on a physical robotic board and wants to decide exactly when and how each move is executed.

Claude Platform offers both routes. The SDK's tool runner runs the tools and sends the results to Claude, which suits the database lookup. Hand-written handling is meant for cases that need custom control over tool execution, such as the robotic board.

On the manual route, the code reads each `tool_use` block (Claude's request to run a tool) in the Claude API response, runs the named tool, and returns a `tool_result` block for it. Errors go back the same way, with `is_error` set to `true`. Without a need for that control, the tool runner is the option to use.